**I'm about to use Claude's Commercial Legal plugin for the first time. How does it learn the way my team handles contracts?**

Start with cold-start-interview, the component of the Commercial Legal plugin meant for first use. It runs an interview whose purpose is to learn your commercial contracts practice. From that interview it writes your team practice profile, which is the plugin's record of how your team works. If you need to adjust one item in that profile later, the plugin's separate customize component lets you do so without repeating the whole cold-start interview.